**I get that the mcp-builder sample tool offers Markdown or JSON, but what does the handler actually write in each case?**

The sample user-search handler in Anthropic's mcp-builder Node/TypeScript guide (v1 of `@modelcontextprotocol/sdk`) branches on `params.response_format`. For Markdown it builds a heading, a line counting the results found and shown, and one section per user with the name followed by the ID in parentheses. For JSON it serializes the structured `output` object with two-space indentation.

```typescript
if (params.response_format === ResponseFormat.MARKDOWN) {
  const lines = [`# User Search Results: '${params.query}'`, "",
    `Found ${total} users (showing ${users.length})`, ""];
  for (const user of users) {
    lines.push(`## ${user.name} (${user.id})`);
    lines.push(`- **Email**: ${user.email}`);
    if (user.team) lines.push(`- **Team**: ${user.team}`);
    lines.push("");
  }
  textContent = lines.join("\n");
} else {
  textContent = JSON.stringify(output, null, 2);
}
```

Each user's Markdown section also lists the email, and the team when there is one.